Mei is building a settings screen for a language-tutoring app. Teachers should be able to pick from a menu of Claude options, and she would rather fill that menu from the service than type the names by hand. She also wants to look up the single entry a teacher has chosen.

Two endpoints in the Claude API beta reference cover these needs. List Models returns the available models, which is what her menu requires. Get a Model returns one specific model, identified by the `model_id` placed in the path.

```
GET /v1/models
GET /v1/models/{model_id}
```

Both are `GET` requests. Mei calls the first to populate the menu, then calls the second with the chosen `model_id` whenever she needs that one model alone.